Starting from nothing, a lab technician wants a short Python script that produces a fresh spreadsheet with a few labels, a row of entries and a total that updates when the numbers change. The xlsx skill in the excel-demo of anthropics/claude-agent-sdk-demos gives Claude this openpyxl pattern:

```python
from openpyxl import Workbook

wb = Workbook()
sheet = wb.active

sheet['A1'] = 'Hello'
sheet['B1'] = 'World'
sheet.append(['Row', 'of', 'data'])

sheet['B2'] = '=SUM(A1:A10)'

wb.save('output.xlsx')
```

`wb = Workbook()` makes the new workbook and `sheet = wb.active` picks its active sheet. Cells accept plain values or formula strings, and `sheet.append([...])` adds a whole row. Writing the total as `'=SUM(A1:A10)'` rather than a number computed in Python keeps the sheet updateable. `wb.save('output.xlsx')` writes the file; because it contains a formula, the skill then requires running `python recalc.py output.xlsx`.